**No errors anywhere, yet whatever our agent saves to memory never shows up in the store afterwards. Self-hosted Managed Agents. Where do I start?**

Check which worker serves the session. The `ant` CLI worker for Claude Managed Agents does not mount memory stores, and the session does not fail because of it. A session that attaches a store runs as usual, the agent finds nothing at `/mnt/memory/<store-name>/`, and nothing syncs back.

If that is your setup, split the work. Leave `ant beta:worker poll --on-work` on the host to run your script per work item, and inside each per-session sandbox run the SDK worker's `EnvironmentWorker.handle_item()`, which services one already-claimed item. Memory stores also require a Linux or macOS host with a writable `/mnt/memory`, so confirm that too.